**Borderline exempt role. Will wage-hour-qa classify it for me?**

No. In Anthropic's claude-for-legal repository, the wage-hour-qa skill of the employment-legal plugin lists classification decisions for borderline cases among the things it does not do. Claude is told to state the researched rule and flag that the question is a close call, and a human then makes the decision. The skill's sample wording for such a flag reads: "The duties test is borderline — this role could go either way. Recommend classifying as non-exempt to be safe, or getting a formal opinion." When the answer is clear under the researched rule, Claude is told to say that plainly. The limit applies to close cases, where the final call on how to classify the role belongs to a person.